"When were we first warned?" asks the head of engineering at a job-board company. Her team is writing a retrospective on a résumé-formatting service that had been built on a Claude 1 model and later had to move to another one. She wants the date of the notice and the date the model went away, and a colleague has been mixing the two up.

The two events are about two months apart. Anthropic announced the deprecation of the Claude 1 models on September 4, 2024. The retirement came later: on November 6, 2024, Anthropic retired the Claude 1 and Instant models. For the retrospective, September 4, 2024 is the warning date and November 6, 2024 is the retirement date. The Model deprecations page of the Claude Platform documentation is where both announcements pointed for more detail.